Because CPT descriptors are licensed by the AMA, they do not ship with the skill that has Claude assign procedure codes from clinical notes. A user who has no CPT lookup connector can still get proposed CPT codes, drawn from Claude's knowledge of the current code set, but Claude is instructed to say that those codes are pending verification against the user's own licensed CPT reference. The skill that sets this rule is procedure-coding, in Anthropic's anthropics/healthcare repository.